`agents.create` in Claude Managed Agents (`client.beta.agents.create` in the TypeScript SDK) produces a persistent agent that is reusable and versioned. It is meant to be called once. The application stores the agent ID from the response and supplies that ID to each later `sessions.create` call. In production code, the create call goes in setup and stays out of the request path.

```typescript
// request path: agent and environment were created earlier, during setup
const session = await client.beta.sessions.create({
  agent: agent.id,
  environment_id: environment.id,
});
```